A trademark search can be aimed at the name of a mark, at phonetic variations, at an applicant, at a class, at goods and services, or at filing details. A Claude marketplace listing claims flexible search options for all of these, combined with what it calls "broad jurisdiction coverage." The product that the listing describes in this way is the Clarivate IPOne CompuMark Trademark MCP server.